**How do I make sure Claude Code uses the 5-minute prompt cache? Several of our configs ask for 1 hour and I don't want to hunt them all down.**

Set `FORCE_PROMPT_CACHING_5M=1`. This environment variable forces the 5-minute prompt cache TTL (time to live) in situations where the 1-hour TTL would otherwise be used.

```bash
export FORCE_PROMPT_CACHING_5M=1
claude
```

It overrides these other controls, so they can stay where they are:

- the variable `CLAUDE_CODE_PROMPT_CACHE_TTL`
- the variable `CLAUDE_CODE_SUBAGENT_PROMPT_CACHE_TTL`
- the variable `ENABLE_PROMPT_CACHING_1H`
- the `promptCacheTtl` setting
- the `subagentPromptCacheTtl` setting

Even if one of those five asks for an hour, Claude Code uses 5 minutes while the force variable is `1`.